$16 USD per million input tokens and $80 USD per million output tokens is what fast mode costs for Claude Fable 5.2 on the Claude API, against $8 USD and $40 USD for Claude Opus 5.5, so cost baselines need redoing. Sending the `fast-mode-2026-02-01` beta header is unnecessary, though harmless on the Claude API. Claude Managed Agents, Claude in Microsoft Foundry, and platforms or hosting options without listed availability for the model all call for deleting the setting. On the rest, Messages API requests retain `speed: "fast"`.